**Connecting the Claude apps gateway to a multi-node Postgres database**

A list of database nodes won't work for the Claude apps gateway. Only a single host fits in `store.postgres_url`, so the value has to be whatever fronts the nodes, such as a virtual IP, a load balancer, or the endpoint of a managed service. To keep signed-in developers working during a failover, make the readiness grace period (`store.readiness_grace_seconds`, v2.1.282 or later on the gateway server) outlast it. With spend limits on and the default fail-open behavior, requests through a replica that stays ready go unmetered until Postgres recovers, so keep the value as low as covers the failover.